**No spans after re-running notebook cells**

If a notebook that traces Claude Python SDK calls with OpenTelemetry (beta) stops tracing after its cleanup step ran, restart the kernel and then run the cells again. Tracing for the process ended when the tracer provider was shut down. That same step is what pushes out the last batch of spans held by an OTLP batch processor, if you added one, so it belongs at exit. The call responsible is `provider.shutdown()`.

```python
provider.shutdown()
```